**Keeping the key out of a local script**

Three engineers share a prototype for a recipe-planning app built on Claude Platform's Managed Agents. Each of them pastes a personal API key into the top of the script, and they overwrite one another's line with every commit.

The Anthropic Python SDK removes the need for that line. When the client is constructed with no arguments, it resolves credentials from the environment:

```python
import anthropic

client = anthropic.Anthropic()
```

It can draw on any of three sources: the `ANTHROPIC_API_KEY` variable, the `ANTHROPIC_AUTH_TOKEN` variable, or a profile created by running `ant auth login` with the `ant` CLI. This no-argument form is the preferred one for local development, and a key should not be hardcoded. Each engineer sets up one of the three on their own machine, and the shared script stays identical for everyone.